**Q: Who actually makes the call to bid in the claude-for-manufacturing plugin, the skill or a person?**

A person does, specifically an estimator. The intake form carries a required `bid_decision_state` with three values: `draft`, `confirmed` and `declined`. The `customer-inquiry-intake` skill produces a bid recommendation, but that recommendation is always `draft`. Only an estimator moves it to `confirmed` or `declined`.

Chain 1, the plugin's RFQ-to-quote chain, gates on this field before the handoff to the `quote-build` skill. The decision state is separate from the form's `recommendation` field, which holds `bid`, `no_bid` or `partial` and which the intake form contract describes as never a decision.